`https://api.anthropic.com/v1/organizations/claude_tag/bundles/{bundle_id}` is the base URL for all credential requests in the Claude Tag API, which is in beta and limited to Claude Enterprise organizations. The `{bundle_id}` segment holds the ID of the Bundle whose credentials are being managed, and paths such as `/credentials` or `/credentials/{credential_id}` are appended to it. Each request to these URLs carries an Enterprise Admin API key along with the Claude Tag API headers.